A recipe app for iPhone is nearly ready for release, and its developer already runs a server that handles user sign-in. She wants Claude's replies in the app without placing a key in the binary. Claude for Foundation Models, the beta Swift package that makes Claude a server-side model in Apple's Foundation Models framework on the OS 27 betas, covers this with the `.proxied` auth mode. Requests travel to her back end at `baseURL`, and that relay adds the Claude API credential on the server, so the shipped app contains no key.

```swift
ClaudeLanguageModel(
  name: .sonnet5,
  auth: .proxied(headers: ["X-App-Token": "..."]),
  baseURL: URL(string: "https://api.example.com/claude")!
)
```

Whatever she puts in `headers` goes out with every request, which gives her server a way to authorize the caller. A proxy that needs no such headers takes an empty dictionary, `[:]`.